**`PUT /v2/meetings/{meetingId}/registrants/status`**

`PUT https://api.zoom.us/v2/meetings/{meetingId}/registrants/status` changes the status of a Zoom meeting registrant. Its body has two fields: `action`, which is `approve`, `deny` or `cancel`, and `registrants`, an array of objects such as `{ id: registrantId }`. The Meeting Automation guide in the partner-built Zoom plugin for Claude implements it as follows:

```javascript
async function updateRegistrantStatus(meetingId, registrantId, action) {
  // action: 'approve', 'deny', 'cancel'
  await axios.put(
    `https://api.zoom.us/v2/meetings/${meetingId}/registrants/status`,
    {
      action: action,
      registrants: [{ id: registrantId }]
    },
    { headers: { 'Authorization': `Bearer ${accessToken}` }}
  );
}
```